A surface grant in Claude Enterprise is cheap to add later and expensive to take away. Giving a group a surface, a place to use Claude such as Claude Cowork or Claude Code, is a role setting that the admin can add at any time. Revoking it costs more: a group that has built its workflows on the surface loses a tool it relies on in the middle of its work, and the admin has to manage that change with the affected members.